A landscape architect spends most of her working day talking: walking sites with clients, meeting nursery suppliers, checking in with her crew. She wears a device that records these conversations, and she wishes that Claude could draw on what was said during them when she sits down to work in the evening.

Areta is a plugin listed in the Claude marketplace at claude.com/marketplace/plugins/areta, under the tagline "Bring your real-life context to Claude". According to its listing, Areta takes conversations captured with the user's wearable and turns them into memories, which the user can come back to and build on later. For the architect, a morning's talk with a client about a garden becomes a memory that she can revisit. To set it up, she opens the Areta page in the marketplace and uses its "Add to Claude" link.